Terraform runs against Claude Models on Google Cloud (Anthropic managed) act as an account that needs an IAM role on the Google Cloud project. For organization-wide resources such as `anthropic_workspace`, that role is `roles/claude.admin`. The Anthropic provider gets the account's identity from Application Default Credentials, so when you set up a `platform = "google_cloud"` block, check which account stands behind those credentials and grant the role to it.